**Q: What happens in Cowork if my preferred browser is offline when a task needs the web? Does Claude just stop?**

It depends on how you phrased the request. This applies when your Team or Enterprise organization has enabled both the Claude Desktop built-in browser and the Claude in Chrome extension, and you've chosen one under Preferred browser in Settings > Cowork. If you asked Claude to use a browser in general terms, Claude tells you the preferred one is offline and carries on with the other. If you named a specific browser, Claude reports that it's unavailable and asks you before switching to the other one.